"Our model suggests the next book a reader will like." That sentence is the heart of a disclosure that a data scientist at an online bookshop has sent to the legal team, and she wonders why they came back asking what is technically different under the hood.

The legal team used `/ip-legal:invention-intake`, a screening skill in the ip-legal plugin of Anthropic's claude-for-legal repository. On its § 101 screen, which checks US subject-matter eligibility, the skill red-flags (🔴) an AI/ML invention when the claim is to the function (recommend, classify, predict) without the specific technical means that improves how the computer performs that function. Her sentence names only a function. The skill's green flags for software and AI point the other way, toward specific technical means and improvements such as a new architecture or a new training technique, so those are the details the team needs from her.